Priya runs engineering at a scheduling company that expects heavy traffic once its MCP server has a directory entry. Her team can build either of two OAuth sign-in methods, and she worries about one that creates a new record whenever somebody connects afresh.

The auth reference of the `build-mcp-server` skill, in Anthropic's mcp-server-dev plugin, addresses this choice. Claude's MCP client supports both `oauth_dcr` (Dynamic Client Registration, or DCR) and `oauth_cimd` (Client ID Metadata Document, or CIMD), but CIMD is recommended over DCR for directory entries. The stated drawback of DCR is that it registers a new client on every fresh connection. For high-volume directory entries such as Priya's, the reference says to prefer CIMD or Anthropic-held credentials. She can therefore build CIMD, or use the `oauth_anthropic_creds` type, in which a partner provides its `client_id` and `client_secret` to Anthropic; the contact for that type is `mcp-review@anthropic.com`.